# Anatomy of a compiled ruleset in the Claude Cookbook content moderation pipeline

The Claude Cookbook guide "Content policy enforcement with Claude" (published August 13, 2026, written in Python) has Claude compile a prose policy into JSON rules. The result, called a ruleset, is a single JSON document with three top-level keys. `rules` holds the machine-checkable rules. `derived_fields` holds LLM-judged booleans that the compiler needed in order to express a clause. `uncompilable` lists clauses that map to no field and no judgment, so that they are surfaced rather than dropped.

Here is one rule from the guide's synthetic ad policy, which illustrates the pattern and is not real advertising guidance:

```json
{
  "id": "5.1_nj_gambling_helpline",
  "policy_ref": "5.1",
  "policy_text": "Gambling creatives running in New Jersey must display the 1-800-GAMBLER helpline.",
  "action": "block",
  "scope": {
    "all": [
      {"field": "state", "op": "eq", "value": "NJ"},
      {"field": "ad_category", "op": "eq", "value": "gambling"}
    ]
  },
  "when": {
    "not": {"field": "disclaimer_text", "op": "regex", "value": "1-800-GAMBLER"}
  }
}
```

A rule carries `id`, `policy_ref`, `policy_text`, `action` and `when`, and `scope` is optional. An `action` of `block` rejects the content, `flag` sends it to human review, and the engine assumes `flag` if the key is absent.

Conditions are trees. The leaves are assertions made of `field`, `op` and `value`, and they combine through `all`, `any` and `not`. Twelve operators exist: `eq`, `neq`, `gt`, `gte`, `lt`, `lte`, `in`, `not_in`, `contains`, `not_contains`, `regex` and `exists`.

The `when` condition describes the violation, as in linters and firewall rules, so a rule that fires means the policy was breached. That is why the helpline requirement above is wrapped in `not`: the rule fires when the helpline pattern does not match.

Compiled output is checked by `validate_document`, a static checker in `engine.py` that the compiler's repair loop uses.